Support for Amazon Bedrock, Google Cloud, Claude Platform on AWS (beta) and Microsoft Foundry ships outside the main artifact of the Anthropic Java SDK. Every platform has its own add-on dependency, which supplies a `Backend` implementation for that platform. The add-on does not replace `anthropic-java`: both stay in the build, with matching versions. Once created, the platform's backend object is handed to `AnthropicOkHttpClient.builder()` through `.backend()`. This example uses the `bedrock-runtime` backend from `com.anthropic:anthropic-java-bedrock`:

```java
AnthropicClient client = AnthropicOkHttpClient.builder()
    .backend(BedrockBackend.fromEnv())
    .build();
```